Daniel administers tools for an engineering office and has been asked to let developers reach their telemetry from Claude. His two questions are whether everyone needs new credentials and which address they should connect to.

The Bronto connector authenticates with each user's existing Bronto login, through OAuth, SSO or Google Social. Admins control which of those login methods are permitted for MCP access, the route by which the connector reaches Bronto, so Daniel decides which ones his developers may use. For the address, users connect the endpoint for their data region, which is either EU or US. If his company's Bronto data is in the EU region, Daniel tells the developers to choose the EU endpoint and sign in with a method he has allowed.